A freelance developer named Priya is adding product descriptions written by Claude to a PHP shop. Out of habit she types her argument names with underscores between the words, and she isn't sure which method sends the request or how the token limit should be spelled.

With the Anthropic SDK for PHP, a message goes to Claude through `$client->messages->create(...)`, where `$client` is an `Anthropic\Client`. The method takes named arguments in camelCase, so the limit is written `maxTokens`, alongside `messages` and `model`:

```php
<?php

use Anthropic\Client;
use Anthropic\Messages\Model;

$client = new Client(apiKey: getenv('ANTHROPIC_API_KEY') ?: 'my-anthropic-api-key');

$message = $client->messages->create(
  maxTokens: 1024,
  messages: [['role' => 'user', 'content' => 'Describe a ceramic teapot in two sentences.']],
  model: Model::CLAUDE_OPUS_5_6,
);
```

Priya then finds Claude's answer in `$message->content`.